**Multi-part tool output becomes one string in Inference hooks**

When a tool returns several parts, a Claude Enterprise Inference hooks server receives them as a single piece of text with newlines between the parts. Any binary part, such as an image, is represented by a placeholder marker, since raw bytes of tool output are never transmitted. Whether the call succeeded is reported separately. In the `tool_result` block, the joined text is the `content` field and the failure flag is `is_error`.